**A cleanup rule that removes more than intended**

"Skip anything with no text" sounds like a harmless rule when saving a transcript. Applied to Claude API responses from a preserved thinking model such as Claude Haiku 5.5, it throws reasoning away, because a reasoning block has no text by default and holds its reasoning in `signature`. Nothing in that serializer needs to mention the `thinking` block type for it to do this. An audit still classes the rule as thinking-block filtering.